**Q: I'm nervous. Once I connect Messages, does Claude get to read every text I have and write wherever it likes?**

No. Enabling a connection does widen Claude's reach: each one you turn on expands what Claude can access and where it can do work. Control over that access remains yours, though. Claude reads only the conversations you allow it to read, and it saves only to apps you have connected, and only when granted permission.

Applied to Claude for Desktop on a Mac, this means the "Read and Send iMessages" extension is used on threads you permit, and "Read and Write Apple Notes" saves a note when you have granted that permission. An app you haven't connected is not a place Claude saves to.